After talking through her holdings with Claude, a freelance illustrator decides to close one of her etoro positions. She wonders whether she can tell Claude to do it, and also whether linking her account means Claude could move her money.

With the official etoro connector for Claude, the answer to both questions is no. etoro's listing on the Claude marketplace states that the connector is read-only, meaning that it retrieves information without acting on the account: "It cannot place, close, copy, or transfer." She can use it to ask about her portfolio, open positions, balances and prices, but the trade itself happens elsewhere. To trade, Claude will send her to etoro, in the app or on the web, where she reviews the trade and confirms it herself.